**Two identity sources for Claude connectors**

Enterprise-managed auth, available on Claude's Team and Enterprise plans, lets an admin authorize a connector once for the whole organization so that members don't each have to authenticate it. Every connector set up this way draws on an identity source, which is the party that vouches for who the user is. There are two.

With IdP-managed auth, which is generally available, the organization's identity provider (IdP) signs the user in and controls who gets access. This option requires single sign-on (SSO) with a supported identity provider. Okta is supported, and more identity providers are coming soon.

Claude-issued auth, currently in beta, takes the identity provider out of the picture, so there is no identity provider setup to do. Claude itself sends the connector a signed assertion under an issuer URL that is unique to the organization. The connected service uses that URL to confirm that Claude signed the sign-in for a current member of the organization, which is why the service has to list the URL as a trusted issuer.

What Claude verifies before signing is narrow. It checks organization membership only. It does not check SSO, multi-factor authentication (MFA), or the connector's own sign-in rules. For Claude-issued auth, neither an IdP nor SSO is required, yet Anthropic still recommends enforcing SSO for the Claude organization.

A connector uses one identity source at a time, never both together. The choice isn't permanent: an admin who starts with Claude-issued auth and later wants IdP-managed auth, or the reverse, can switch on the same setup screen.